The sosa-governor skill is part of Sosa Governor, a Claude marketplace plugin that provides SOSA (Supervised, Orchestrated, Secured, Agents) governance for Claude Code. Its description says it handles on-demand governance audits, compliance checks and reporting. It is meant to be used when the user says phrases such as "run SOSA audit", "check compliance", "show trust scores" or "SOSA report".